**Orchestrating, scheduling and budgeting agents from a Google Cloud project**

An engineer who wants several agents working together can use multiagent orchestration, with dynamic workflows and session threads. Recurring work maps to scheduled deployments, and spending maps to session budgets, whose amount is given in cents ("500" is $5). GitHub access, vaults, permission policies, memory stores, outcomes, event deltas, async tools and agent configurations are offered alongside them, and all of these carry a beta label. The MCP connector and the Files API, which come from the Messages API, can be used with these agents as well. All of this describes Claude Managed Agents on Claude Models on Google Cloud (Anthropic managed).